All models versus four models is the gap between the two Bedrock platforms when a Claude Messages API prompt is measured in advance. The narrow list consists of Claude Sonnet 4.6, Claude Haiku 4.5, Claude Opus 4.5 and Claude Opus 4.6, counted by way of Amazon Bedrock's `CountTokens` API, and it belongs to Amazon Bedrock (bedrock-runtime). The broad coverage, where token counting is available whichever model is chosen, belongs to the platform called simply Amazon Bedrock.